Ravi wants to change a single color in Claude Code and fears that he must spell out every color in the interface to do so. He has been putting the job off for that reason.

A custom theme file in `~/.claude/themes/` needs far less. It has three fields, and each one is optional:

- `name` is a string that sets the label displayed in `/theme`. It defaults to the slug, meaning the filename without `.json`.
- `base` is a string naming the built-in preset to start from, with `dark` as the default.
- `overrides` is an object that maps color token names to color values.

Any token missing from `overrides` falls through to the base preset, so Ravi lists only what he wants changed:

```json
{
  "base": "dark",
  "overrides": {
    "error": "#ff5555"
  }
}
```